A cosmetics brand's developer is asked to clone the Claude Enterprise Security posture page inside the company intranet, with the same product groups and the same numbers. An exact copy is out of reach for two reasons.

The first is timing. Each request to the Compliance API's Security posture endpoint evaluates every control again, and so does each load of the page. A setting can change between the two, or fail to be read for one and not the other, so figures can disagree.

The second is grouping. The page groups controls by product, while the response's only grouping field is `section`, with values such as `identity_access`. The page does not make its groups from sections alone, so they cannot be rebuilt. Counting by `section` works but gives different rows. The intranet view uses sections and displays `evaluated_at`, the evaluation time.